**Q: Half the peer set for my target is private. Can Claude benchmark against those companies, or only listed ones?**

It handles both. The comps analysis Skill in Claude for Financial Services compares a target company with selected peers using public and private company data. It generates peer benchmarking tables with valuation multiples and operating metrics that auto-refresh with live data.

You get two outputs: an Excel spreadsheet with peer financial data and valuation multiples, and a written analysis of the peer selection rationale and key insights.

The suggested data sources are FactSet, CapIQ, or Daloopa for public company fundamentals, and PitchBook for private company fundamentals and M&A transactions. The Skill is in research preview, open only to Claude for Financial Services users who sign up on the waitlist.